**The `commands/` directory of a plugin**

`commands/` is a directory in a Claude Code plugin that holds skills as flat Markdown files, such as `commands/custom-cmd.md`. This differs from `skills/`, where each skill has its own subdirectory containing a `SKILL.md` file. Claude Code supports both locations, so a plugin that keeps skills in `commands/` works. For a new plugin, use `skills/`.

```text
my-plugin/
└── commands/
    └── custom-cmd.md
```